# Worked example: matching a campaign's tasks to Claude Marketplace listings

Suppose a marketing team is planning a product campaign and has four jobs to cover. It looks through Claude Marketplace, where teams find partner tools and services that help them get more from Claude, and considers products that Anthropic announced there on November 4, 2026. Each match below rests on Anthropic's description of the product.

**Job 1: learn how the brand performs in AI search.** AirOps fits. It is an agentic platform for AI search strategy, content and multichannel execution, and it helps marketing teams analyze brand performance in AI search and connect the results to pipeline and revenue.

**Job 2: turn the creative brief into assets.** Runway generates and edits video, images and audio. The team could use it to get from the brief to finished assets, and to edit footage by giving instructions in natural language.

**Job 3: update the website.** Webflow offers built-in tools to build, manage and optimize websites. The team's marketers, designers and developers can all make changes with it, as can agents, and controls and governance are built in.

**Job 4: ship a small app prototyped with Claude.** Netlify Enterprise deploys apps, sites and agents to a global edge network and produces preview URLs on every change. It helps teams move what they build with Claude from prototype to production with no infrastructure to configure. SSO (single sign-on), role-based access and audit logs are included.

Anthropic grouped AirOps, Runway and Webflow as tools for marketing and creative work, and it placed Netlify under development infrastructure for engineering teams.